**Q: I'm new to administering Claude Tag and keep seeing "bundles" in the settings. What is a bundle, and when would I want one?**

In Claude Tag, a bundle is a named collection of access and guidance: connectors, repositories, domain entries, plugins, and instructions. Claude takes on everything in it wherever the bundle applies. A connector, for reference, gives Claude its own credential for one of your tools so it can act there from Slack.

Bundles serve two main purposes. They give a group of channels identical access, and they let you add a connector to only some channels from the very start. Adding bundles requires the **Owner** role or the **Claude Tag Admin** permission in your Claude organization.